**A beekeeping logbook that makes people wait**

A hive-inspection app keeps one chat open per apiary all season. When the chat grows too long, the app freezes it, asks Claude for a recap and then resumes, and beekeepers notice the gap. Background compaction, also called async compaction, removes that wait: the request for a summary runs while the conversation continues on its full history, and the returned block later replaces the messages it summarized.

Two limits apply. The feature is a beta of the Messages API on every platform that offers it, enabled with `compact-2026-09-04`, and only select models support it. Support also varies by platform. The Claude API lists 18 models, while Microsoft Foundry (hosted on Azure) lists 7. The developer should therefore check the app's model against the list for the exact platform that serves it.